**`OTEL_METRIC_EXPORT_INTERVAL`, `OTEL_LOGS_EXPORT_INTERVAL`, `OTEL_TRACES_EXPORT_INTERVAL`**

These three environment variables control how often the Claude Code CLI exports metrics, logs and traces during a Claude Agent SDK run. Setting each to `"1000"` shortens all three intervals from their defaults (60 seconds for metrics, 5 seconds for traces and logs), so data reaches the collector before a short task has finished. In Python, add them to the dictionary that already holds your exporter configuration:

```python
OTEL_ENV = {
    # ... exporter configuration ...
    "OTEL_METRIC_EXPORT_INTERVAL": "1000",
    "OTEL_LOGS_EXPORT_INTERVAL": "1000",
    "OTEL_TRACES_EXPORT_INTERVAL": "1000",
}
```